# Metadata only content mode (`metadata_only`)

Metadata only, written `metadata_only` in the Anthropic SDK, is the default content mode for OpenTelemetry tracing of the Claude API. A content mode determines whether spans, the individual steps of a trace, hold model prompts and responses. Under Metadata only they do not. Spans still carry identifiers, timing, status, and token counts. They also carry text that you chose yourself, such as the names and descriptions of your agents and tools and the names of your MCP servers.